**Wait for the warm-up to return, then open the doors**

To lower time-to-first-token on the opening user interaction, a voice or chat product built on the Claude Messages API needs its system prompt cached beforehand. The sequence has two steps. First, at launch or on a timer, the application sends a request with `max_tokens: 0` and a `cache_control` marker on the system prompt. Second, after that request finishes, it lets real user messages through, and they find the prefix in the cache. This technique is called prompt cache pre-warming.